The plugin that Diego wrote for Claude Code runs on his laptop and breaks on his coworker's. He soon finds why: the hook configuration points to a script under his own home directory.

Portability is one of the best-practice areas that all skills in the plugin-dev plugin emphasize, and it has three rules:

- Use `${CLAUDE_PLUGIN_ROOT}` everywhere.
- Use relative paths only.
- Use environment variable substitution.

`${CLAUDE_PLUGIN_ROOT}` is the variable that plugin-dev's hook-development skill covers for portable paths. Diego's fix is to remove the absolute path and write the script's location with that variable. Any other machine-specific values in the plugin should come in through environment variable substitution. The string `${CLAUDE_PLUGIN_ROOT}` is also listed among hook-development's trigger phrases, so he can mention it when asking for help.